More than one directory can be called `data`, so credential deletion for a compromised Claude Enterprise MCP tunnel on Docker Compose spells out the whole path to keep the others safe. The goal of the removal is that a new install doesn't use the old certificate authority again. The command targets the install's `data/` directory in this form:

```bash
sudo rm -r /path/to/mcp-tunnel/data
```